Sofia's Claude Code plugin tests ran for weeks on a machine with git 2.30. After she upgraded Claude Code, `claude plugin eval` refused to start and called her git too old. She wonders why nothing complained earlier.

The `claude plugin eval` command runs a plugin against test cases and scores the results. Before Claude Code v2.1.283, it didn't check the git version. On a git older than 2.31, the suite ran with the repository's git hooks, credential helpers and similar programs left on, because that git ignores the environment configuration that Claude Code uses to switch them off. Her earlier runs therefore took place with those programs able to execute.

From v2.1.283, the command stops before any case and exits 1 on such a git. Sofia checks both versions, installs git 2.31 or later, and runs the suite again:

```bash
claude --version
git --version
```